`claude-opus-5-6` is the model on every request in Anthropic's Python example that combines the Claude Message Batches API with prompt caching. The `max_tokens=16000` setting and the cached `system` blocks are also constant throughout. What differs per request is the `custom_id`, an identifier built as `f"analysis-{i}"`, and the user question placed in `messages`.

```python
shared_system = [
    {"type": "text", "text": "You are a literary analyst."},
    {"type": "text", "text": large_document_text, "cache_control": {"type": "ephemeral"}}
]

message_batch = client.messages.batches.create(
    requests=[
        Request(
            custom_id=f"analysis-{i}",
            params=MessageCreateParamsNonStreaming(
                model="claude-opus-5-6",
                max_tokens=16000,
                system=shared_system,
                messages=[{"role": "user", "content": question}]
            )
        )
        for i, question in enumerate(questions)
    ]
)
```